**Q: Some of my students get right answers for the wrong reasons. Does Claude's check-for-understanding skill do anything to catch that?**

It does. Anthropic's `k12-check-for-understanding` skill requires at least one item that lets a student reach the correct answer by a faulty method, or that exposes partial understanding in a "correct" response. The skill calls this discrimination. It also requires every item to reveal thinking as well as correctness. In multiple-choice items, each distractor (wrong choice) maps to a named error from the error map that Claude builds before writing. In constructed-response items, where students produce their own answer, the prompt explicitly asks for the explanation, justification or work. The wording fits the grade: "How do you know?" at grade 3, "Explain how you decided" at grade 6.